Anthropic's article "Build responsive web layouts" (October 10, 2025) illustrated a four-step Claude Code workflow using an example product dashboard that breaks on tablet viewports. In the example, navigation overlaps content, cards don't reflow properly, and the sidebar pushes the main content off-screen. The steps, under the article's own headings, were "Audit existing layouts", "Implement targeted fixes", "Verify the fixes work" and "Test across viewport ranges".